An operator facing a Claude Managed Agents session stalled with `stop_reason: budget_reached` chooses between keeping a limit and dropping it. Keeping one means picking an amount greater than the list cost consumed so far. The earlier cap is not the benchmark: the new figure can sit above or below it, as long as it exceeds consumed cost. Dropping the limit means clearing the field on the session with `"budget": null`:

```json
{ "budget": null }
```